Aisha runs a small solar installation firm and keeps a folder of funding programs and public bids she has never found time to read. Last year she spent a weekend on an application for which the firm turned out to be ineligible.

In the Claude Small Business plugin, the `grant-rfp-writer` skill (a set of instructions for one task) finds grants and bids that a business qualifies for, says which are worth pursuing and drafts the application. Its default tools are Docusign, Google Calendar, Google Drive or Microsoft 365, and Trello.

With the plugin added on a Pro, Max, Ultra, Team or Enterprise plan, Aisha types `/` and picks the skill, or describes the job in plain English. The application comes back as a draft, and nothing is sent until she approves it.